Kenji has a folder of expense-filing skills and wants every Claude app to recognize it as one installable plugin, with a visible release number and a blurb for people deciding whether to add it.

That is the job of the plugin manifest, created at `.claude-plugin/plugin.json`. Only the manifest goes inside `.claude-plugin/`. These are the fields every Claude surface and Anthropic's directory read:

```json
{
  "name": "expense-reports",
  "displayName": "Expense Reports",
  "version": "1.0.0",
  "description": "File, track, and approve expense reports from a conversation, using your finance system's connector and your company's approval rules.",
  "author": { "name": "Example Corp", "url": "https://example.com" },
  "license": "MIT"
}
```

`version` is the release number people see, and Kenji should raise it each time he releases. `description` is the text people read before installing, so his blurb goes there.